**What Claude sends to `tool_search_tool_regex_20251119`**

With `tool_search_tool_regex_20251119` in the `tools` array of a Claude API request, Claude 4.5 and later models look for tools by writing Python `re.search()` patterns. They do not write natural language queries for this variant of the tool search tool. Matching ignores case, so the pattern `"weather"` also matches a description that spells the word "Weather". A pattern can be at most 200 characters long.

```json
{"type": "tool_search_tool_regex_20251119", "name": "tool_search_tool_regex"}
```